**Q: We share a channel with a partner company through Slack Connect. I figured Claude would work there like in any other channel once the app was installed. Am I wrong?**

It works differently there. A Slack Connect channel is one shared with another company, and the Claude Slack app answers in such a channel only where it has been turned on. The people who can turn it on are an Owner or a Claude Tag admin of your Claude organization. Even after that, Claude operates in the shared channel with limited access. If you want Claude answering there, ask one of those people to enable it.